A venture analyst is preparing a one-page profile of a company whose software uses AI to review developers' proposed code changes, and he needs the basics: who started it, when, what it runs on and how big it is. The company is CodeRabbit, an AI code review platform founded in 2023 by Harjot Gill, its CEO. Its stack is the Claude Platform and Claude Code. For scale, Anthropic's article of May 27, 2026, "How CodeRabbit used Claude to build an agent orchestration system," reported that CodeRabbit reviewed 2 million pull requests (PRs) per week across more than 15,000 customers. The analyst should attach that date to both figures, since they describe the company at the time of the article.